**Logging configuration changes to `~/claude-config-audit.log`**

A running record of when Claude Code's configuration changed, from which source, and in which file can be built with one `jq` command that appends a JSON line per event:

```bash
jq -c '{timestamp: now | todate, source: .source, file: .file_path}' >> ~/claude-config-audit.log
```

Checking that it records anything takes two steps: change a settings file from a separate editor during a live session, and then read the log. For Claude Code to run the command, register it in `~/.claude/settings.json` as a hook of `"type": "command"` with `"matcher": ""` under the `ConfigChange` event. Changes that skip that event's hooks are not logged.